A designer working on onboarding asks how people get from the approval page into the app inside Zoom once they have authorized it. The Hello World Zoom App in the Zoom plugin, a partner-built Claude plugin in anthropics/knowledge-work-plugins, does this with a deeplink, a URL that opens the app in the Zoom client. After the `/auth` route has exchanged the OAuth code for tokens, it requests the link from Zoom's API and redirects to it:

```javascript
const deeplink = await axios.post('https://api.zoom.us/v2/zoomapp/deeplink',
  { action: '' },
  { headers: { 'Authorization': `Bearer ${tokenResponse.data.access_token}` } }
);

res.redirect(deeplink.data.deeplink);
```

Here `tokenResponse` is the reply from the token exchange. The body is `{ action: '' }`, and the new access token goes in a Bearer header, so the exchange has to succeed first. If either call fails, the route answers 500 with "Authorization failed".